**I'd heard that only the Haiku models can run without thinking, and that it's experimental. True?**

Neither part is right. Turning off thinking on the Messages API is a stable feature, and it spans three model families:

- **Opus:** Claude Opus 5, Opus 4.8, Opus 4.7, Opus 4.6 and `claude-opus-4-5-20251101`
- **Sonnet:** Claude Sonnet 5.5, Sonnet 5 and Sonnet 4.6
- **Haiku:** Claude Haiku 5.5 and `claude-haiku-4-5-20251001`

Claude Sonnet 5.6 is absent because it always thinks. The `thinking.type` value varies by model: Claude Sonnet 5.5 takes `between_tools`, while Claude Haiku 5.5 and Claude Opus 5 take `disabled`, all three at `high` effort or lower. The feature is also eligible for zero data retention (ZDR), with restrictions applying to Covered Models.